The `github_repository` resource in Claude Managed Agents (beta) mounts a GitHub repository on a session, and it also delivers skills: reusable, filesystem-based instructions that give an agent domain expertise. At session start, the platform scans the `.claude/skills` directory at the repository's root, and every skill it finds there becomes available to the agent. Such repository skills need no upload to the workspace and no entry in the agent's `skills` array. This discovery runs in cloud sandboxes.